**Resources on a self-hosted environment**

Pairing configured resources with a self-hosted environment that cannot mount them makes a Managed Agents deployment run fail at session creation. Managed Agents is a beta feature of the Claude API, and the failure is visible in the records that `GET /v1/deployment_runs` returns, for example with `has_error=true`. The run's `error` field identifies this mismatch between the deployment's resources and its environment with the type `self_hosted_resources_unsupported_error`.